The Zoom Healthcare API, as inventoried in the rest-api skill of the partner-built Zoom plugin for Claude (in Anthropic's knowledge-work-plugins repository), has 3 endpoint operations spread over 2 path templates:

```
/clinical_notes/notes
/clinical_notes/notes/{noteId}
```

The inventory groups endpoints by tag, and this API has only 1 tag, `clinicalnotes`, which holds all 3 operations. One GET operation uses the first path, while a GET and a PATCH use the second.